**We run several Kubernetes service accounts in one namespace. Can a single Claude federation rule cover all of them, and should it?**

It can. A Workload Identity Federation (WIF) rule for the Claude API matches a token's `sub` claim through `subject_prefix`, and a trailing `*` turns the value into a prefix match. To cover the whole `inference` namespace, you would write:

```json
"match": {
  "subject_prefix": "system:serviceaccount:inference:*",
  "audience": "https://api.anthropic.com"
}
```

Whether you should comes down to one test: is every Kubernetes service account in that namespace meant to map to the same Anthropic service account? Use the wildcard only when the answer is yes. Otherwise stay as specific as the workload allows, with a full value such as `system:serviceaccount:inference:inference-worker`.